Omar built a helper agent that searches a legacy codebase and reports where old functions are still called. He wrote "only look, never change anything" in its instructions, but he would rather the helper simply had nothing except reading and searching tools.

In the Python Agent SDK, the optional `tools` field of `AgentDefinition` (the dataclass that configures a subagent) is a list of the tool names available to that agent. Omar had left it out, and an agent without `tools` inherits every tool available to subagents. Naming three tools narrows the set:

```python
from claude_agent_sdk import AgentDefinition

finder = AgentDefinition(
    description="Finds remaining uses of deprecated functions",
    prompt="Search the codebase and list each use you find.",
    tools=["Read", "Grep", "Glob"],
)
```

He then registers `finder` under a name in the `agents` dict of `ClaudeAgentOptions`.